For looking at the runs of an automation, Claude has three tools called `list_workflow_runs`, `check_workflow_run` and `get_run_output`. For triggers, the events such as Stripe payments or Calendly bookings that start an automation, it has four: `search_triggers`, `get_trigger_fields`, `get_trigger_field_choices` and `get_trigger_run`. All seven belong to the Zapier connector in the Claude marketplace.